MIT is the license that covers Anthropic's cookbook on document generation, data analysis and business automation with Claude's Skills. A developer who wants to know the terms before adapting its notebooks on Excel, PowerPoint and PDF creation or on custom skills will find the statement in the License part of the README, which points to LICENSE for the details. The material in question is the Claude Skills Cookbook, found under `skills/` in the GitHub repository `anthropics/claude-cookbooks`.